A ski-rental chain is about to build its first booking agent. The lead developer's plan is a long setup program that creates the agent and its environment through API calls, with a wiki page recording which settings are current.

Claude Managed Agents (beta) has a recommended route for most users that replaces both pieces: define agents and environments as files, keep them under version control, and sync them with Anthropic's CLI command.

```
ant apply
```

The definitions then live in the team's repository, where a change is an edit to a file followed by a sync. Choosing the CLI does not mean adopting a separate system. The CLI and the SDKs both drive the same underlying Managed Agents endpoints, so the booking app can still use SDK methods such as `client.beta.sessions.create` in Python or TypeScript to start sessions.